**Signed in with a different account (Claude for Government sign-in page)**

The **Signed in with a different account** page appears in Claude for Government when the agency's identity provider returns an email address other than the one the person typed. The person can continue as the returned address. If sign-in then finds no organization, a tenant administrator either verifies the domain of the returned address or corrects the address that the identity provider sends.